An agent that tags game footage for a youth football league started its Saturday run with a $3 limit, which turns out to be too low for a tournament weekend. The developer raises the recurring job's limit to $10, checks the session in progress and still finds $3.

That is how budgets work on a scheduled deployment in Claude Managed Agents (beta header `managed-agents-2026-04-01`). The deployment creates a session each time its cron schedule fires, and it copies its `budget` onto that session at fire time. A later change to the deployment's `budget` applies from the next fired session only. A session already running keeps the cap it was created with.

Two updates are therefore involved. The deployment update, with `amount` set to `"1000"` (cents, so $10), covers future Saturdays. Today's run needs its own session update to get a different cap.